**Four stages of one agent: the Agent SDK workshop's guided demo**

Anthropic's `anthropics/agent-sdk-workshop` repository opens with a Python exercise called `01-guided-demo`. It holds two things constant, the agent and the task, and varies one thing at a time. The task is to prepare a company briefing. The learner runs the agent four times, flips a single switch between one run and the next, and watches the briefing work get progressively better.

Stage 0 is the baseline. All three switches are off, and the agent amounts to chat with a system prompt. This first run supplies the output that later runs are compared with.

At Stage 1 the learner turns on `ENABLE_TOOLS`, and the agent gains the ability to look things up. Its research tools live in `tools.py`, where they are marked with the `@tool` decorator.

Delegation arrives at Stage 2 through `ENABLE_SUBAGENTS`. A sub-agent is a specialist that the main agent hands work to. The demo describes its specialists as `AgentDefinition` specs, which are collected in `subagents.py`.

The last switch, `ENABLE_MEMORY`, belongs to Stage 3 and lets the agent remember from one run to another. Two pieces in `memory.py` make that possible: a memory tool and a context-injection hook.

| Stage | Switch turned on | What the agent does | File to look at |
|---|---|---|---|
| 0 | none | Chats with a system prompt | none |
| 1 | `ENABLE_TOOLS` | Looks things up | `tools.py` |
| 2 | `ENABLE_SUBAGENTS` | Delegates to specialists | `subagents.py` |
| 3 | `ENABLE_MEMORY` | Remembers between runs | `memory.py` |